A freelance programmer has built a bot for a yoga studio that joins Zoom classes and plays a warm-up clip. The bot appears in the participant list, yet the students see no picture from it.

The Zoom plugin's send-raw-data guide, in the anthropics/knowledge-work-plugins repository, lists this symptom for the Zoom Meeting SDK for Windows. According to the guide, when no video shows from a virtual camera (custom video sent in place of a real camera), the cause is `isVideoOff = true` in the join parameters. The fix is to set `isVideoOff = false`, because video has to be on to use the virtual camera. The guide's video bot example sets it before joining:

```cpp
JoinParam joinParam;
joinParam.userType = SDK_UT_WITHOUT_LOGIN;

JoinParam4WithoutLogin& params = joinParam.param.withoutloginuserJoin;
params.isVideoOff = false;  // Video ON to use virtual camera
```

The example then passes these parameters to `meetingService->Join(joinParam)`.